Not everything on an async raw response needs `await` in the `anthropic` Python SDK 1.x. Code that logs the status, URL, headers, request ID, retry count or elapsed time of a `.with_raw_response` call carries over from 0.x untouched, on `APIResponse` and `AsyncAPIResponse` alike. These values are read as ordinary attributes: `.status_code`, `.url`, `.headers`, `.request_id`, `.retries_taken` and `.elapsed`. The same holds for `.http_response`.

```python
print(raw.headers["request-id"], raw.elapsed)  # no await, sync or async
```